**My agent has a roster of subagents, and now it has to review several hundred documents. Is the roster enough, or is there something better for that volume?**

Turn on dynamic workflows. In Claude Managed Agents (beta), a roster is the list of agents a coordinator delegates to, and a session holds 25 child threads at once, so hundreds of pieces would have to go through in batches. With dynamic workflows, the agent writes a program that runs many agents in phases, and the server executes it in the background as a workflow run. When the pieces outnumber what the roster can run at once, a run finishes them without batching.

The feature suits every agent that uses other agents, plus any job with many pieces: large document reviews, cross-checking many sources, or repeating one step across many items. It requires the `multiagent_20261001` type, which Amazon Bedrock doesn't accept.